**Walkthrough: a customer's first hour in a Java tutoring app on Claude Models on Google Cloud (Google managed)**

A tutoring company serves schools, and each school is an end customer with a user profile, the record whose ID attributes Claude requests to that customer.

*Before launch.* The company links every Google Cloud project that will send user profile IDs to the organization that creates its profiles. It then tells its Anthropic account team which projects it linked. A company that offers zero data retention (ZDR) has an earlier step: it reviews how to keep ZDR off a Google Cloud project before linking one for end customers who aren't eligible.

*At sign-up.* A school registers, and the sign-up handler creates its user profile right then. A new profile can take a minute or more to reach Claude Models on Google Cloud (Google managed), so creation does not belong right before the first request.

*At the first lesson.* The app uses the latest SDK client for this platform, created in Java with `VertexBackend`. It passes the school's ID in the client's user profile argument, and the client sends the `anthropic-user-profile-id` header. The ID does not go in the request body on this platform.

Services in other languages follow the same pattern and create the client differently:

| Language | Created with |
|---|---|
| Python | `AnthropicVertex` |
| Go | `vertex.WithGoogleAuth()` |
| C# | `AnthropicVertexClient` |
| Ruby | `Anthropic::VertexClient` |
| PHP | `Anthropic\Vertex\Client` |
| Rust | `vertex::Client` |